A parking operator sends drone photos to Claude and asks for a point on each empty space. Its code converts those points back to the original photo by assuming that the model saw at most 1,568 pixels on the long edge. On Claude Opus 5.6, the markers can land on the wrong spaces.

That assumption comes from Claude Opus 4.6, 4.5 and 4.1. Claude Opus 5.6 has high-resolution image support, and it is automatic.

| Limit | Claude Opus 4.6, 4.5, 4.1 | Claude Opus 5.6 |
| --- | --- | --- |
| Long edge | 1,568 pixels | 2,576 pixels |
| Visual tokens | 1,568 | 4,784 |

Code that rescales point or bounding-box coordinates must use the higher limits with Claude Opus 5.6, because the lower ones can give wrong coordinates. The operator should update both constants in its conversion code.